One student task appears on all three science worksheets and again near the end of the teacher's plan, where a single teacher-only line says when to use it. The task has to call on the lesson's foregrounded Science and Engineering Practice (SEP). This is the Anchor Activity, inserted as `from_shared: anchor_activity`. After it come two explanations, each pairing a specific tier design choice with its reasoning, headed "Why this works (1)" and "Why this works (2)", and finally Next Steps. Anthropic's `k12-lesson-differentiation` skill closes its integrated science plan in that order.